**Q: I don't want to click approve on every shell command my Claude Managed Agents agent runs, but letting everything through makes me nervous. Is there a middle setting?**

Yes, the `auto` permission policy. Set it in the `default_config` of the prebuilt toolset:

```yaml
type: agent_toolset_20260401
default_config:
  permission_policy:
    type: auto
configs:
  - name: web_fetch
    enabled: false
  - name: web_search
    enabled: false
```

With `permission_policy: {type: auto}`, the server sorts each tool call into one of three results. It runs calls that it judges safe, it denies high-risk calls, and it pauses a call that it cannot judge. This is the recommended default for the toolset. For a specific tool that a person must review before it runs, use the `always_ask` policy on that tool instead.